The Subject Alternative Name on a server certificate that you issue for an MCP tunnel in Claude Enterprise can take one of two forms. It can list a DNS name for each route's hostname. Alternatively, it can contain the wildcard `*.<your-tunnel-domain>`, where the placeholder stands for your tunnel's domain. The wildcard covers all routes on the tunnel.